Lena owns a bicycle repair shop. Her ads cost money every day, few bookings come from them, and she is nervous about any tool altering her account before she has seen what it plans to do.

The item that fits is `ads-manager`, included in the AdWhispr Ads & Marketing Agent plugin in the Claude marketplace. Its listing says it manages and optimizes the user's own ad accounts from chat, and it lays out three steps: "read what is spending and converting, find the leak, and make the one change that matters." For Lena, that means looking at where her money goes and what brings results, locating the waste, and then making a single change. Her worry is addressed by the condition attached to that change: `ads-manager` gives a preview before anything applies, so she sees the edit ahead of time.